A developer on a warehouse-scheduling tool parses the logs of a self-hosted Claude Managed Agents server with regular expressions, and still can't see why some requests fail.

Three logging settings address this. `logging.format` is `text` by default and also accepts `json`. `logging.level`, the lowest level that gets logged, takes `debug`, `info`, `warn`, or `error`, and defaults to `info`. `logging.errors` defaults to `false`; turning it on adds the error messages of `4xx` and `5xx` responses to the log.

```yaml
logging:
  format: json
  level: debug
  errors: true
```

With `logging.errors` enabled, a logged message can quote a value that the client sent, so request content can show up in the log. The developer puts these keys in the server's YAML settings file and restarts the server.